**Letting an agent's code reach package registries**

If an agent's code needs public package registries, the sandbox it runs in must be built to allow them. With Claude Managed Agents (beta), the platform provisions that sandbox upon receiving a user event for the session, and the build is determined by the environment configuration. This Python SDK call creates a cloud environment with `limited` networking and package managers allowed:

```python
from anthropic import Anthropic

client = Anthropic()

environment = client.beta.environments.create(
    name="quickstart-env",
    config={
        "type": "cloud",
        "networking": {"type": "limited", "allow_package_managers": True},
    },
)
```

Sessions that reference this environment get a sandbox built from these settings.